While tuning prompts for a museum's audio-guide scripts, a developer keeps opening an editor, writing a throwaway program, running it and deleting it. All she wants is to try a request from her terminal, look at the part of the reply that matters, and later reuse the same command in a script.

The `ant` CLI suits both halves of that habit. It is Anthropic's official command-line tool for the Claude API, built for interactive use as well as shell scripting, so a command she tests by hand can move into a script. It offers typed flags for describing a request and response transforms for reshaping what comes back.

Releases of `ant` are published at `github.com/anthropics/anthropic-cli`. The latest version is `2.24.0`.